A site reliability engineer at an online grocery is documenting how an order-support agent delegates work. She has two separate questions: may it make up a temporary helper on the spot, and which already saved helpers may it start?

Both answers are in the Anthropic Terraform provider's `anthropic_beta_agents` data source, which reads Claude Managed Agents. The `subagents` setting says whether the agent can spawn session threads, and `items.multiagent.multiagent_20261001.subagents.enabled` has two read-only attributes:

```text
subagents.enabled.inline_agents       (Attributes)
subagents.enabled.predefined_agents   (Attributes List)
```

`inline_agents` answers her first question. It says whether the agent can define inline agents, which are not saved, when it spawns session threads. `predefined_agents` answers the second. It lists saved agents that this agent can spawn as session threads, each resolved to a specific version, so her document can name versions as well as agents.